Practical implementation frameworks and resources, live technology demonstrations and a look at market trends for AI in financial services are all part of one on-demand session from Anthropic. It also presents what Anthropic and AWS observe in the financial services industry (FSI), covering the urgency around AI and the business impact of financial services use cases, along with a real-world customer story. That customer is Norges Bank Investment Management (NBIM), and the webinar is "Transforming the world's largest sovereign wealth fund with Agentic AI: NBIM's journey with Anthropic and AWS."